Automatic privilege reduction or full shutdown can be triggered before a deviating AI agent causes damage, provided three capabilities work together: baselines of normal behavior, anomaly detection, and automated response. The organization itself should define that response, fit it to the risk, and design it so that operational impact is minimal. This guidance appears in Anthropic's Zero Trust for AI agents guide.